Sixty-two tool calls spread over eight math tasks, or 7.75 per task, is what an agent needed with a calculator that had a blank tool description and a blank description for its `expression` parameter. Seven of the eight answers were scored correct (87.5%), and the mean task duration was 22.73s. These figures come from the sample Evaluation Report in the Claude Cookbook's Python notebook "Tool evaluation", published September 10, 2025, whose code sets the model to `claude-sonnet-4-6`. They describe that one recorded run.